**Matching three price pairs to Claude models**

Three pairs of figures, all in USD per million tokens (MTok), appeared in Anthropic's pricing announcements of July and August 2026. The pair $3 / $15 was a planned September 1, 2026 increase that was called off on August 10. The pair $2 / $10 began as an introductory offer and was made standard that same day. Both concern Claude Sonnet 5. The remaining pair, $5 / $25, was the price of Claude Opus 4.8 and became the July 24, 2026 launch price of Claude Opus 5.